**Q: I'm running eval tuning on a Claude app for a product lead who set the spending limit. How strictly do I treat that number?**

A: When cost is a guardrail in eval hill-climbing (change the app, re-run a fixed eval, repeat), there are two opposite mistakes. One is ignoring the ceiling: if the next round would exceed it, ask the lead first and go over only with approval. The other is treating it as a wall. If you reach the limit while the held-out test score is clearly still climbing, don't stop cold; offer to continue and let the lead decide whether more rounds are worth the spend.